A developer's Go tool for summarizing real-estate listings gets an error from the Claude API. To see what went over the wire, he is about to set up a local debugging proxy.

The Anthropic Go SDK can show him the exchange directly. API failures come back as `*anthropic.Error`, which he extracts with Go's `errors.As`. From there, `RequestID` identifies the request, `DumpRequest(true)` returns the serialized HTTP request, and `DumpResponse(true)` returns the serialized HTTP response.

```go
_, err := client.Messages.New(ctx, params)
if err != nil {
	var apierr *anthropic.Error
	if errors.As(err, &apierr) {
		println("Request ID:", apierr.RequestID)
		println(string(apierr.DumpRequest(true)))
		println(string(apierr.DumpResponse(true)))
	}
	panic(err.Error())
}
```

Here `params` is his `anthropic.MessageNewParams` value. For a one-line log, `err.Error()` is informative too: when the API returned an error status, its text includes the status code and any request ID.